**Tool definition: platform availability**

Tool definition, the practice of giving Claude a tool's name, description and input schema so that it can call the tool, has stable status. It is stable on each of these platforms: the Claude API, Amazon Bedrock, Amazon Bedrock (bedrock-runtime), Claude Platform on AWS, Claude Models on Google Cloud (Anthropic managed), Claude Models on Google Cloud (Google managed), and Microsoft Foundry.